The stop reason `requires_action`, when it appears on a session-idle event in Claude Managed Agents, says the session is waiting on the client. Java code reaches it through `event.asSessionStatusIdle().stopReason()` in the Anthropic Java SDK, whose Managed Agents calls live under `client.beta()`. Since an idle event can carry this reason, an unconditional `break` on `isSessionStatusIdle()` is a mistake. The exit needs a guard so that streaming continues while the session waits:

```java
if (event.isSessionStatusIdle()) {
    // requires_action: waiting on you, keep streaming
    if (!event.asSessionStatusIdle().stopReason().isRequiresAction()) break;
}
```